Token management for Claude's Microsoft 365 connector, with work or school accounts, follows Microsoft Entra ID. Refresh tokens expire after 90 days of inactivity by default, which requires re-authentication; a token lifetime policy in Entra ID can customize this. Access tokens typically expire within 60-90 minutes under Entra ID defaults and are refreshed automatically. Admins or users can revoke access at any time through Microsoft Entra ID, and the connector neither sees nor stores passwords.